**Just clicked Connect on Snowflake. Quickest way to confirm Claude Tag sees it?**

Go to a channel where the connector is on, start a new thread, and ask:

```text
@Claude what can you access from this channel?
```

Claude replies with a list, and Snowflake shows up in it once the connector is live.

Both conditions matter for the test. The channel has to be one where the Snowflake connector is on, and the thread should be new, because new threads pick up the connector on their own. In a thread that already existed, you have to ask Claude to use Snowflake by name.